**Q: I've always pasted my subject line into the preview text. Does the newsletter template in Anthropic's marketing plugin do the same?**

It does not. The plugin's `content-creation` skill says preview text should complement the subject line and not repeat it. The subject line itself stays under 50 characters and either creates curiosity or states clear value.

Inside the email, the structure begins with a header or hero, meaning a visual anchor with a one-line value statement. The body has 2-3 content blocks, each scannable and opened by a bold intro sentence. There is one primary call to action (CTA) per email, and the footer holds the unsubscribe link, company info and social links.